An organization that has outgrown its rate limits or usage tier on Claude Platform on AWS can ask Anthropic support for more from inside the Claude Console. The answer arrives at the contact email supplied, and only one request per organization is allowed in 24 hours. This route is closed if HIPAA readiness, Zero Data Retention (ZDR), or customer-managed encryption keys (CMEK) apply to the organization. Otherwise, sign in with the Admin role, open `platform.claude.com/spending/rate-limits`, and click **Request higher limits** at the top right.